`client.Beta.Organization.ClaudeTag.SlackWorkspaces.List` lists ClaudeTag Slack workspaces. This beta method in the Anthropic Go SDK takes a context and a params struct, with no workspace ID. It calls GET /v1/organizations/claude_tag/slack_workspaces and returns `*pagination.PageCursor[anthropic.BetaClaudeTagSlackWorkspace]`, a cursor-paginated page whose items have the same type that `SlackWorkspaces.Get` returns a pointer to.

```go
client.Beta.Organization.ClaudeTag.SlackWorkspaces.List(
	ctx context.Context,
	params anthropic.BetaOrganizationClaudeTagSlackWorkspaceListParams,
) (*pagination.PageCursor[anthropic.BetaClaudeTagSlackWorkspace], error)
```